A contractor named Mateus is wiring up a download script for an engineering team. His first attempt puts the Artifact's human-readable title into the URL, because that is the name everyone on the team uses when they talk about it.

The Compliance API endpoint Download Code Artifact Version Content, `GET /v1/compliance/apps/code/artifacts/{artifact_id}/versions/{version_id}`, expects something else in the first slot. The `artifact_id` path parameter is a string holding the Artifact ID, which is a tagged ID: an identifier that looks like `cart_abc123`. Mateus replaces the title with that ID, so the start of his path reads `/v1/compliance/apps/code/artifacts/cart_abc123/versions/` followed by the version identifier.

Should the request come back with `404`, the causes include an Artifact that doesn't exist and an Artifact that his API key cannot read.